The pitch-deck skill in Anthropic's financial-services GitHub repository gives Claude three steps for when converting a PowerPoint deck to PDF or images fails. First, check that LibreOffice is installed:

```
which soffice
```

Second, try an alternative conversion command:

```
libreoffice --headless --convert-to pdf presentation.pptx
```

Third, if conversion still fails, open the file manually in PowerPoint or LibreOffice and export it from there.